**Cache control milestones in the Anthropic Python SDK**

Cache control in the Anthropic Python SDK passed two milestones. Version 0.64.0, released on 2025-08-13, made the 1 hour TTL (time to live) cache control generally available. Version 0.83.0, released on 2026-02-19, added top-level cache control, also called automatic caching. The two features are separate: a project on a version from 0.64.0 through 0.82.0 has the generally available 1 hour TTL but predates top-level cache control.